`client.organization.plugin_marketplaces` is the Anthropic Python SDK resource for reading and changing an organization's plugin marketplaces. Its `retrieve(marketplace_id, **params)` method sends GET /v1/organizations/plugin_marketplaces/{marketplace_id}, and `update(marketplace_id, **params)` sends POST to that same path. Both return a `PluginMarketplace`. The `list(**params)` method takes no marketplace ID, sends GET /v1/organizations/plugin_marketplaces, and returns `SyncPageCursor[PluginMarketplace]`. Below, `client` is the SDK client.

```python
marketplace = client.organization.plugin_marketplaces.retrieve(marketplace_id)
marketplace = client.organization.plugin_marketplaces.update(marketplace_id, **params)
marketplaces = client.organization.plugin_marketplaces.list()
```